# Decision Guide: Where a Forecast Detail Belongs

Task 5 of the initiating-coverage skill, part of the equity-research plugin in Anthropic's anthropics/financial-services repository, splits forward-looking material between Projection Assumptions and Scenario Analysis. This guide matches a detail to its place.

**A growth driver for one product line** goes in revenue by product (1,000-1,500 words). Every major product category carries a compound annual growth rate (CAGR), 8-12 detailed points with quantified drivers, year-by-year growth assumptions and key risks.

**A regional market dynamic** belongs in geographic revenue (500-800 words), where each major region has a CAGR and 6-8 detailed points.

**A margin, cost, working capital, investment or tax input** fits under Other Key Assumptions (500-700 words). That part holds gross margin drivers and a bridge; R&D, S&M and G&A expenses as a percentage of revenue; days of sales, inventory and payables outstanding (DSO, DIO, DPO) as specific figures; justified CapEx as a percentage of sales; and the tax rate.

**A catalyst with expected timing** is listed in the Bull Case (500-700 words).

**A downside trigger with a likelihood percentage** is listed in the Bear Case (500-700 words).

**The reason one outcome is most likely**, along with a weighted-average target, sits in the Base Case (300-500 words).

**Anything that weighs the cases together** goes in the Scenario Comparison (200-300 words): the key metrics table, probability-weighted outcomes, risk/reward and path dependency.

Whichever case is being written, it must state a probability, key assumptions, a rationale, and per-share values for discounted cash flow (DCF), trading comps and the target.